While coding against Claude Platform's organization management endpoints, you will need exact parameter names, the shape of each response and the method for paging through results. Endpoint parameters, responses and pagination are documented together at `https://platform.claude.com/docs/en/api/admin.md`. That page is the Admin API reference, the counterpart to the Admin API guide that deals with authentication.